Seeing some value other than `refusal` in `stop_reason.type` is not yet proof that a Claude Managed Agents turn went through. Code that returns early at that point skips a second place where a safety classifier's decline can appear, and that place is `stop_details.type`. In JavaScript, the early exit needs one more condition:

```javascript
function outcome(stop_reason, stop_details) {
  if (stop_reason.type !== "refusal" && stop_details?.type !== "refusal") {
    return "not refused";
  }
  return "refused";
}
```

The `?.` operator is there because `stop_details` is `null` on turns that weren't refused.